A runbook for a translation agency's subtitle tool needs a line telling the next admin where company-held encryption keys are listed in Claude. The author opened the Data retention page and saw nothing about adding keys, so the line is still blank.

On Claude Platform, customer-managed encryption keys (CMEK) live in the Claude Console under **Encryption keys**, a section of the Data retention page. The direct address is `https://platform.claude.com/data-controls/retention#encryption-keys`. When the section doesn't show, open the dropdown menu at the top of the page and select **Organization**. From that section an Organization Admin can click **Add key** to register an Azure Key Vault key and **Verify** to check it. The runbook should include both the address and the dropdown hint.